**Briefing for administrators: Claude Code 2.1.290**

This briefing covers the changes in version 2.1.290 of Claude Code, Anthropic's terminal coding tool, that touch sign-in, managed settings, browser access and networks.

*Claude apps gateway.* The gateway's sign-in approval page received a Deny button. Pressing it ends the pending sign-in, and the terminal that was waiting stops within seconds. The gateway also presents a certificate to the identity provider, and it logs a warning throughout the last 30 days before that certificate expires.

*Managed settings.* The release added two warnings. The first appears when a managed settings file is a link whose target lies outside the managed settings folder. The second appears in /status and in doctor, and it reports that managed settings are ignoring sandbox allowRead paths or allowed domains that a user configured.

*Claude in Chrome.* A project's settings files lost the ability to turn on this browser integration. The remaining ways to enable it are the `--chrome` flag, the `/chrome` command and a person's own user settings. A `browser_batch` call is allowed 90 seconds before it is reported as timed out, where the earlier limit was 60 seconds.

*Network behavior.* The environment variable `CLAUDE_CODE_DISABLE_NONESSENTIAL_TRAFFIC` was extended so that it also skips the connection warm-up at startup. MCP startup behind a network proxy improved too: when the proxy blocks an MCP server with HTTP 403, Claude Code no longer retries that server three times.